**`include_partial_messages` / `includePartialMessages` and structured output (Claude Agent SDK)**

The option `include_partial_messages` (Python) or `includePartialMessages` (TypeScript) makes the Claude Agent SDK yield raw API streaming events as they arrive, alongside the usual `AssistantMessage` and `ResultMessage`. It has a known limitation with structured output, the feature that returns typed JSON from the agent. With the option on, that JSON streams as a tool call's `input_json_delta` chunks, and those chunks are unvalidated. Only the validated result reaches the final `ResultMessage.structured_output`.

```python
from claude_agent_sdk import ClaudeAgentOptions

options = ClaudeAgentOptions(
    include_partial_messages=True,
    allowed_tools=["Read", "Bash"],
)
```